While writing the architecture notes for a recipe-import app, a developer draws a box for Claude and wants to label what stays behind after each call. The app sends pasted recipe text along with a description of the fields it wants back: title, ingredients, steps.

The app uses structured outputs, the Claude Platform feature that makes a response follow a JSON schema sent with the request. Structured outputs have qualified eligibility for zero data retention (ZDR), and restrictions apply to Covered Models. Under those terms, prompts and Claude's outputs are not stored. Only the JSON schema is cached, for up to 24 hours since it was last used.

For this app under ZDR, the pasted recipe and the extracted result are not kept. The schema listing title, ingredients and steps may be cached, and the 24 hours count from its most recent use.